**Q: Ever since we rolled out `managed-mcp.json`, our developers' claude.ai connectors have disappeared from Claude Code. They miss them. Can we have both?**

You can. The key you want is `allowAllClaudeAiMcps`. It tells Claude Code to load the claude.ai connectors that it fetches itself alongside your deployed `managed-mcp.json`, instead of suppressing them.

An administrator has to make this change, because `allowAllClaudeAiMcps` is a managed-only key. Claude Code reads it only from a managed source, meaning the settings your organization deploys, such as a `managed-settings.json` file. A developer who adds it to a user or project settings file won't get the connectors back, since the key has no effect there.